**Why a one-line edit is not a small edit**

Reviewing a pull request late on a Friday, a release manager named Ingrid sees that a colleague has pointed an automated account's access grant at a different Anthropic workspace. Only one line changed, and she wonders whether Terraform will simply adjust the existing grant.

It will not. The block is an `anthropic_workspace_service_account` resource from the Anthropic Terraform provider (public beta), which records a service account's membership in a workspace. Its `workspace_id` argument cannot be updated in place, so changing it replaces the resource: Terraform destroys it and re-creates it.

The same rule covers `service_account_id`, the tagged ID of the account being added. Swapping in another account's ID also destroys and re-creates the resource. Ingrid should therefore treat an edit to either `workspace_id` or `service_account_id` as the removal of one membership and the creation of another.